Level 2 of the five-level dependency map in Anthropic's `close-management` skill (finance plugin, knowledge-work-plugins repository) depends on completion of Level 1 and holds six month-end tasks, each with a stated input. Bank reconciliation needs cash entries and the bank statement. Revenue recognition needs finalized billing/delivery data. The accounts receivable (AR) subledger reconciliation needs all revenue/cash entries, and the accounts payable (AP) subledger reconciliation needs all AP entries/accruals. FX revaluation needs all foreign currency entries posted. Remaining accrual journal entries need a review of all source data.